**True or false: six claims about the whole-application user profile in EFS**

Enterprise Frontier Safeguards (EFS) has a path in which a single user profile stands for a platform's entire application. Test each claim before reading the answer.

1. *Answering No to the question about end users is the only condition.*
False. The platform also has to hold the key and bucket. With both conditions met, one user profile covers the whole application.

2. *An approved profile can be reused with a different key or bucket.*
False. Use it only with the key and bucket that you hold for this path.

3. *The path leaves out the eligibility check.*
True. It skips the eligibility mark as well. The profile still needs approval for the whole application.

4. *Claude Platform on AWS follows the path exactly as Claude Platform does.*
False. The path is for Claude Platform. Claude Platform on AWS counts as a cloud platform, and on a cloud platform you ask your account team before creating any user profiles.

5. *The user profile shows which customer a message belongs to.*
False. One profile serves all of your customers and doesn't distinguish them. Record the ID that you use for the customer alongside each message ID.

6. *Verification belongs before approval, to save time.*
False. Send the test requests after the approval and before real traffic, then look in your bucket and confirm that new objects appear.